**Java, Managed Agents webhook verification: exact code and imports, please.**

Two imports from the Anthropic Java SDK are needed, `com.anthropic.core.UnwrapWebhookParams` and `com.anthropic.core.http.Headers`:

```java
import com.anthropic.core.UnwrapWebhookParams;
import com.anthropic.core.http.Headers;

var webhookEvent = client.beta().webhooks().unwrap(UnwrapWebhookParams.builder()
    .body(rawBody)
    .headers(Headers.builder().putAll(requestHeaders).build())
    .build());
```

The params builder takes two inputs from the incoming Claude Managed Agents webhook request. `rawBody` is the body as it arrived. `requestHeaders` is a `Map<String, List<String>>`, which you convert into the SDK's `Headers` type through `Headers.builder().putAll(...).build()`.

The beta `unwrap` method checks signature and timestamp and returns the parsed event, or throws `AnthropicWebhookException`. If `client` came from `AnthropicOkHttpClient.fromEnv()`, the secret is taken from `ANTHROPIC_WEBHOOK_SIGNING_KEY`.